# Questions and answers: what to ask AWS about EFS on Amazon Bedrock

**Anthropic's guide to Enterprise Frontier Safeguards (EFS) describes a control one way. Will Amazon Bedrock behave the same?**

Not necessarily. EFS on Bedrock is a beta, and during that period some controls, as well as data retention, can differ on Bedrock from what Anthropic's EFS guide says. AWS is the party that can give the details.

**Why does an Amazon S3 bucket matter so much?**

EFS on Bedrock goes live only when your organization connects a bucket of its own. Before that point, Bedrock stores copies of your prompts and responses in storage managed by AWS, which isn't EFS, even if Bedrock already reports `enabled`.

**Is there a model that can go without the bucket?**

Claude Opus 5.6 can, on one condition: AWS has to confirm that zero data retention is on for that model. Look into how retention works for Claude Opus 5.6 on Bedrock before setting up EFS for it.

**AWS confirmed zero data retention for Claude Opus 5.6. Can our other models skip the bucket too?**

Don't assume so. The confirmation is about Claude Opus 5.6, and other models call for their own question to AWS before you use them without a bucket.

**Is there anything to check in our own records first?**

Find out whether your company has a Business Associate Agreement (BAA) with Anthropic. If it does, EFS is not currently available for your organization on Amazon Bedrock.